**Q: I supervise a law school clinic and someone mentioned a Claude plugin built for us. What does it actually cover?**

That would be Legal Clinic, a plugin listed in the Claude marketplace at claude.com/marketplace/plugins/legal-clinic. Its listing describes work that spans a clinic's semester. The plugin sets up the clinic, onboards students and runs structured intake. It also tracks deadlines with what the listing calls "malpractice-aware caution," and it hands off cases when the semester ends. According to the listing, Legal Clinic is "built within ABA Formal Op. 512." You install it through the "Add to Claude" button on its marketplace page.